An administrator who wants one policy entry to cover all plugin marketplace repositories of a single GitHub owner can write it in Claude Code v2.1.223 or newer. The entry matches that exact owner's repositories, and it can go in `strictKnownMarketplaces` to allow them or in `blockedMarketplaces` to block them. It is a `github` source whose `repo` takes the form `owner/*`, which no place outside those two lists supports.

```json
{
  "blockedMarketplaces": [
    { "source": "github", "repo": "your-org/*" }
  ]
}
```